**Signing in to a managed MCP server without registering your own client (Claude Desktop)**

An organization that prefers not to register its own OAuth client for an MCP server can let Claude Desktop use a client identity hosted by Anthropic, which vouches for that client every time a token is requested. The option works only when the hosted signer has been enabled for the organization, and the Claude.ai sign-in is required. Issuer URLs go in `authorizationServer`, and sign-in is pinned to exactly those URLs. Release v1.32885.1 (2026-08-18) introduced this behavior as the value `hosted` for `mode` in `managedMcpServers[].oauth`.